**Timeline: the retirement of the Intuit QuickBooks connector in Claude**

Two QuickBooks integrations for Claude overlap at the end of 2026: an older one, the Intuit QuickBooks connector, and its successor, the Intuit QuickBooks plugin. The dates below come from the Claude changelog entry "Bringing QuickBooks Financial Platform into Claude."

**December 7, 2026.** The Claude changelog announced the new Intuit QuickBooks plugin. The plugin replaces the older connector as that connector retires, so people who use QuickBooks in Claude can keep doing so by switching. A user makes the switch by adding the plugin from Plugins and connecting their Intuit account.

**December 22, 2026.** The older Intuit QuickBooks connector leaves Claude Marketplace on this date, according to the changelog.

**Until the January 2027 cutoff.** The connector remains usable for as long as it keeps working. During that time it can still send invoices, estimates and payment links. It can also still get reports, bills, customers, payroll and loan details.

**January 2027.** The older connector stops working. The announcement names the month and gives no specific day.

One task belongs to each user's own schedule. After switching to the plugin, the changelog advises moving automations and skills over and then disconnecting the older Intuit QuickBooks connector.